Days after the plant's questions went out, an inside sales rep forwards the customer's reply. She wonders whether this starts a fresh quote file or simply updates the bid score.

Neither, in the `rfq-to-quote` skill of Anthropic's Claude for Manufacturing plugin. An answer is new source material, so it re-enters at step 2, the extraction step, not at step 5, the bid/no-bid score. It is extracted with its own source reference, the gaps register of missing items shrinks, and step 5 re-scores on the fuller picture. The answer revises the existing inquiry and never opens a new one. Each answer is matched to its question by the numbers in the saved `open_questions`. When the inquiry came from the Open work page, the reply's first line says so: *"Picking up EH-RFQ-0912 from your Open work page, paused at step 5."*